**The playback prompt in the demonstration pattern**

The playback prompt is the message built for Claude when a user triggers a saved workflow, meaning a previously recorded demonstration of a task. Anthropic's article "Best practices for computer and browser use with Claude" (May 13, 2026) calls constructing it the most important piece of the pattern. The message contains three things: the user's intent, a context block explaining the demonstration format, and the recorded screenshots. The context block tells Claude how to interpret annotated screenshots and how to adapt when the live UI differs from the recording.